A QA engineer at an online bookshop is writing a test for the job that takes former staff out of the shop's organization. He needs to know what a good answer looks like so that his assertions check the right fields.

The job calls the Claude API's Remove User endpoint, `DELETE /v1/organizations/users/{user_id}`. When the call succeeds, the returned object has three fields:

- `type` is the deleted object type. For Users it is always `"user_deleted"`.
- `user_id` is a string with the User's ID.
- `id` is a string too, but it is deprecated. It always has the same value as `user_id`, which should be used in its place.

His test can assert that `type` equals `"user_deleted"` and that `user_id` matches the ID that the job sent.